**I'd like to look at who I'm competing with in search and also check on a business's reviews. Can OpenSEO for Claude help with both, and what are the tools called?**

The OpenSEO plugin for Claude lists tools on both fronts. On the competitor and domain side, its Claude marketplace listing includes `find_serp_competitors`, `get_domain_overview` and `get_domain_keyword_suggestions`. On the business side, it lists `get_business_profile`, `get_business_reviews` and `get_business_updates`, and `get_business_reviews` is the one whose name matches your question about reviews. Competitor research and keyword research are two of the search engine optimization (SEO) tasks that OpenSEO's description says you can do with the plugin.